**Glossary for reading axt-verify output**

These terms apply to `axt-verify`, Anthropic's open-source, single-binary Go verifier for the Access Transparency log on Claude Platform. The log is in beta, and the verifier runs on your own infrastructure.

**Checkpoint.** A signed statement that commits to all log entries so far through a Merkle tree hash.

**Origin.** The checkpoint's first line, which names the log. `axt-verify` derives the expected value from the organization UUID given with `--org`, a UUID that you take from the Claude Console. A checkpoint with any other origin line is rejected.

**Built-in key.** A log signing key that ships inside a release, so the tool never asks the API which key to trust. When Anthropic rotates a key, upgrade on the switch date to the release that carries the new one.

**State file.** The path passed with `--state`. It holds the checkpoint and progress that the last `run` saved. The next `run` proves that the log is an append-only extension of that checkpoint, compares previously verified events with their records, and saves fresh values.

**`--from` and `--from-trusted` files.** Checkpoint files that you hand to the tool. Both kinds must carry your origin, and a `--from` file's signature must also verify under the release's built-in ECDSA key. A violation gives exit status `1`.

**Outcome.** One of four results per event. *Verified* means a leaf rebuilt from the served event is committed at the event's index in the signed log. *Pending* means the index is beyond the latest published checkpoint. *Not logged* means the event came without an index. *Failed* corresponds to exit status `1`.

**Report.** The origin, the verified checkpoint's tree size and root hash, the tree size where the append-only check started, and event counts by outcome. With `--json`, it is one JSON object on each line.